A mistyped model name once slipped into a planetarium's show-script generator, so its developer is adding a build check that compares the configured ID against an allowlist. The generator runs on Claude Managed Agents sessions (beta, header `managed-agents-2026-04-01`), where a session is an agent instance within an environment. Twenty model IDs are supported, in five families:

- **Haiku:** `claude-haiku-5-5`, `claude-haiku-4-5-20251001`
- **Sonnet:** `claude-sonnet-5-6`, `claude-sonnet-5-5`, `claude-sonnet-5`, `claude-sonnet-4-6`
- **Opus:** `claude-opus-5-6`, `claude-opus-5-5`, `claude-opus-5`, `claude-opus-4-8`, `claude-opus-4-7`, `claude-opus-4-6`, `claude-opus-4-5-20251101`
- **Mythos:** `claude-mythos-5-2`, `claude-mythos-5-1`, `claude-mythos-5`, `claude-mythos-preview`
- **Fable:** `claude-fable-5-2`, `claude-fable-5-1`, `claude-fable-5`

The check should match whole strings rather than a pattern. Two IDs carry a date suffix, `claude-haiku-4-5-20251001` and `claude-opus-4-5-20251101`, and one, `claude-mythos-preview`, has no version number at all.